**Give me the recipe for a pre-migration dry run. Our service builds `messages` by hand and we're heading to Claude Fable 5.2.**

The goal is to find mid-conversation edits to `system`, `tools`, or earlier messages, which cause a 400 error on Claude Fable 5.2 once thinking blocks are sent back.

1. Send `thinking-binding-controls-2026-08-01` in the `anthropic-beta` header.
2. Set `thinking.block_binding.prefix_mismatch_behavior` to `"drop_block"`.
3. Run a session and log `input_transformations`.
4. Fix the edit behind every `prefix_binding_mismatch` entry.

Run it against your current model, Claude Fable 5.1 or Claude Opus 5.5. If you use the MCP connector without pinning a server's tool list, also run it against `claude-fable-5-2`, because a changing tool list counts as an edit for Claude Fable 5.2 thinking blocks.